**One long outage or forty small stoppages**

One long outage and forty chronic small stoppages can add up to the same number of minutes, and the forty are usually the easier problem to fix. Sorting downtime on only one measure would conceal whichever problem that measure ignores. For this reason the morning production report always includes a ranking by total minutes alongside a ranking by how often stoppages occur. The requirement comes from the downtime log step of `daily-production-report`, a skill in the Claude for Manufacturing plugin.